**Code review: a request forwarder for Enterprise Frontier Safeguards on Google Cloud**

The change under review sends end customers' requests to Claude Models on Google Cloud (Google managed) from a project with Enterprise Frontier Safeguards (EFS, beta) turned on. EFS stores retained prompts and responses in the platform's own Cloud Storage bucket. The service passes along customers' HTTP headers, and this is the submitted Python call:

```python
from anthropic import AnthropicVertex

client = AnthropicVertex(project_id="my-project", region="us")

message = client.messages.create(
    model="claude-fable-5-2",
    max_tokens=256,
    messages=[{"role": "user", "content": "Hello"}],
)
```

**Comment 1: the profile ID is missing.** Each end customer has a user profile, and its ID travels in the `anthropic-user-profile-id` header. The SDK fills in that header from a parameter, so add it:

```python
message = client.messages.create(
    model="claude-fable-5-2",
    max_tokens=256,
    messages=[{"role": "user", "content": "Hello"}],
    user_profile_id=profile_id,
)
```

**Comment 2: overwrite the forwarded header.** Since this service forwards customers' headers, it must replace any incoming `anthropic-user-profile-id` with the ID that we stored for that customer.

**Comment 3: confirm the client setup.** `AnthropicVertex` needs the SDK's Google Cloud support installed. The endpoint has to be in a region where we saved a bucket, so `us` is right only if we saved one there.

**Comment 4: check status first.** Call `client.user_profiles.retrieve(profile_id)` on an `anthropic.Anthropic()` client and proceed only when `programs.efs.status` is `active`. Our C# and Go services read the same field as `Programs.Efs.Status`. Recheck later on `pending`, and treat `rejected` as a customer who can't use EFS.

**Comment 5: plan for propagation delay.** A `storage_not_approved` error is a prompt to check that the request names an active profile. A newly created profile can need a minute or more to reach Google Cloud.